**400 error on `user.custom_tool_result`. The call was waiting for approval, and I figured sending the result would count as approving it.**

A result doesn't replace the approval. For a custom tool call that needs confirmation, Claude Managed Agents (beta) requires the `user.tool_confirmation` event first and the `user.custom_tool_result` event second. A result sent ahead of the confirmation gets a 400 error, which is what you hit.

That's the one exception to flexible ordering in a session with async tools, the mode in which the agent keeps working while tool calls run. Apart from it, you can send results and confirmations in any order, and you can send them while the session is `running`, without waiting for it to go idle.